An Enterprise member's new Claude Cowork task opens in a different approval mode depending on where it's created. In the Cowork side panel in Chrome, the starting mode is already "Automatically approve"; everywhere else it remains "Manually approve." The side panel behavior is already subject to an organization control in **Organization settings > Capabilities**, the setting called **Start new tasks in "Automatically approve" mode**.